To keep its records small, a board-game rulebook editor throws away the half-finished text of each paused response. The developer reasons that the finished block will arrive whole later anyway.

That holds while resuming works. In Resumable Messages (beta, header `resumption-2026-10-08`), a block that completes arrives in `content` with all of its output from every request. A token isn't always at hand, though: it expires after 24 hours, and some stops come with none. For that case, the application should save any incomplete text, so that it can continue without a token.

The text is in the response's `incomplete_content`, for example in an `incomplete_text` item, or in the block's stream events. During a normal resume, those items stay in storage and aren't sent back in `messages`.